**Got `memory_path_conflict_error`. Now what?**

That error, from the beta Memories API for Claude Managed Agents memory stores, means the path you gave when creating or renaming a memory is taken by another memory or overlaps another memory's path. The error's `conflicting_memory_id` field references the memory in the way, and the fix depends on what you were after.

If you need the path, free it by renaming or deleting the memory that `conflicting_memory_id` references, and then retry your request. If what you really wanted was to change that memory instead of creating a new one, update it:

```
POST /v1/memory_stores/{memory_store_id}/memories/{memory_id}
```